Every setting for a school cafeteria's menu planner arrives as a Java system property, and the developer would like the Claude connection to follow that habit rather than depend on the shell environment.

The Anthropic Java SDK accepts system properties as an alternative to environment variables. `AnthropicOkHttpClient.fromEnv()` reads `anthropic.apiKey` for the API key, `anthropic.authToken` for an auth token and `anthropic.baseUrl` for the base URL. Despite the method's name, no different call is needed:

```java
AnthropicClient client = AnthropicOkHttpClient.fromEnv();
```

When both exist, a property wins over its matching variable, so `anthropic.baseUrl` beats `ANTHROPIC_BASE_URL`. Credentials deserve more care. A key or token set outside the code should go in `ANTHROPIC_API_KEY` or `ANTHROPIC_AUTH_TOKEN` instead of a `-D` flag, because other users of the same computer might be able to read the command line.